A marketing copywriter, Priya, now gets drafts from an AI tool quickly, but she spends her energy explaining what she is after and judging what comes back. Her junior colleague, who has no clear goal for the piece, accepts weak drafts without noticing. The Production Lens lesson in Claude Academy's AI Fluency for Creative Work course describes what both are experiencing: AI shifts effort from execution, the making itself, to direction. Direction depends on two things, knowing what you want and recognizing quality. Effort is one of the lens's three production constraints, alongside Time and Resources, and here it has moved rather than vanished. Priya can help her colleague by having him settle what the piece should do first, then assess each draft's quality against that aim.